**Common Room lookup or web search: a comparison**

Two of the methods in the Common Room plugin's my-company-context.md reference retrieve descriptive material about the user's own company. The plugin is a partner-built entry in Anthropic's knowledge-work-plugins repository, and the reference directs Claude to use the two methods under different conditions.

| | Common Room lookup | Web search |
|---|---|---|
| When it applies | Listed second, with no condition attached | If Common Room data is sparse or looks stale |
| What is consulted | The user's company, looked up as an Organization | The company's customer case studies, product pages and marketing materials |
| What it provides | Firmographics, industry and description | Fresh positioning context |

Firmographics are descriptive facts about a business. The reference explains the role of web search by noting that Common Room firmographics alone don't capture fresh positioning context, so case studies and marketing material fill the gaps. The search therefore depends on what the Organization lookup returns.

Outreach and prospecting are two of the places where the gathered context is applied. When composing outreach, Claude is told to ground the pitch in the user's specific product and positioning, a part of the message that the reference labels the value bridge. Prospecting draws on the user's ideal customer profile (ICP): if the user doesn't specify criteria, the ICP criteria are offered as default filter suggestions. They are suggestions, and the instruction covers only the case where the user has given no criteria of their own.